At a university on Claude Enterprise, an administrator has blocked outside Claude accounts from connecting services with campus email addresses. She then hears that a lecturer linked a Canva Education account on the .edu domain to a personal Claude account without any error, and she suspects a misconfiguration.

This can be expected behavior of "Restrict verified-domain connectors to your enterprise." The check relies on the connected service sharing the account's identity during the connection process, so that Claude can confirm the email domain of the account being connected. When a service doesn't share that identity, Claude can't perform the check and the connection proceeds normally. This happens in a small number of cases even on supported connectors, and some Canva Education (.edu) accounts are an example. Where the restriction can't be evaluated, the connection is allowed rather than blocked.